**Self-hosted sandboxes for Claude Managed Agents from Java**

Teams that host their own sandboxes for Claude Managed Agents got Java client support on 2026-05-19, and sandbox helpers were included with it. A developer who needs to know where that support began should look to release 2.33.0 of the Anthropic Java SDK.